Marketing teams that want to analyze how their brand performs in AI search, and to connect the results to pipeline and revenue, are the audience for one partner listing on Claude Marketplace. The platform is agentic and covers three things: AI search strategy, content and multichannel execution. Anthropic announced it on November 4, 2026 under the name AirOps.